Diego starts his code review sessions with a custom agent he named `reviewer`. When he came back after lunch to continue a conversation, he used to keep a sticky note reminding himself to type the agent name again so the session would pick up with the same agent.

Claude Code 2.1.32 (February 5, 2026) removed the need for the note. That release updated `--resume`, the flag for continuing an earlier conversation, so that by default it re-uses the `--agent` value specified in the previous conversation.

```bash
claude --agent reviewer
# later
claude --resume
```

When Diego resumes the review conversation this way on 2.1.32 or later, Claude Code applies `reviewer` again without his repeating the `--agent` flag.